Planning next year's hiring, a head of engineering asks whether adopting a leading model from an outside lab means his team has little left to build. Balyasny Asset Management (BAM), an investment firm, offers one data point. Its Chief AI Officer, Charlie Flanagan, said in an interview Anthropic published on September 17, 2026: "We use Anthropic's frontier models, but most of the infrastructure is built in-house at BAM, including the execution harness, data access, and review controls." The models come from Anthropic, while BAM builds the layer that runs the work, the layer that reaches its data, and the checks applied to outputs. Flanagan also said that BAM's harness and Claude Fable 5 are both necessary for a production-quality result.